The maintainer of a birdwatching identification bot marks its long field guide for reuse, then measures the same prompt twice, expecting the second measurement to reflect a stored copy. Nothing suggests the guide was stored, and he wonders whether his markers are broken.

The measurement cannot test them. His markers are `cache_control` blocks, used by prompt caching, which reduces cost and latency on repeated prompts by caching prompt prefixes. Caching happens only during actual message creation. Claude's token counting endpoint, called in Python as `client.messages.count_tokens`, produces its `input_tokens` estimate without any caching logic, so counting a prompt never caches it.

He does not need to strip the markers for counting, since a token counting request may include `cache_control` blocks. To have the field guide cached, the bot has to send it in a real Messages API request that creates a message.